No Docker, no Postgres and no cloud: those are the three things that one persistent-memory plugin for Claude says it does without. Its database is SQLite, embedded inside one binary written in Rust. "Local-first" and "zero cloud dependencies" are the phrases its Claude marketplace listing uses for this arrangement, and the plugin in question is Perseus Vault.